**New here. Are the agents inside a workflow run a black box, or can I watch them? And how do I halt them?**

They are visible. In Claude Managed Agents (beta), a workflow run executes a program that your agent wrote to run many agents, and each of those agents works in its own session thread. The server creates the threads as the workflow needs them.

You can list, read, and stream a run's threads as you would any child thread. When one of them makes a tool call that waits on your client, you can answer it from the primary stream, which is the session's event stream. Stopping goes through the agent: to stop a run's threads, ask the agent to stop the run.